# Worked example: a compliance review agent that cites building codes

A compliance review app examines structural reports, and its codebase already contains two functions, `lookup_building_code` and `search_building_code`. The goal is a Claude agent whose findings point to specific code sections. This example uses TypeScript and the tool runner, the beta Claude SDK feature that handles the tool use loop.

Demos often return hardcoded data, but a real tool wraps a function the application already has. Each existing function gets a short tool definition built with the `betaZodTool()` helper, which requires Zod 3.25.0 or later. Zod is a TypeScript library for declaring and validating data shapes.

```typescript
import { betaZodTool } from "@anthropic-ai/sdk/helpers/beta/zod";
import { z } from "zod";

const lookupTool = betaZodTool({
  name: "lookup_building_code",
  description:
    "Look up a specific building code section by its identifier. Returns the full text of that code section.",
  inputSchema: z.object({
    section: z.string().describe("The building code section to look up"),
  }),
  run: async ({ section }) => lookup_building_code(section),
});
```

Two fields carry most of the weight. `inputSchema` takes the place of a handwritten JSON schema and also checks the input that Claude supplies. `run` is what executes when Claude calls the tool, and its body is one line that hands off to the existing function, the same one a manual loop would have called directly.

`search_building_code` is wrapped the same way, with a Zod schema of its own. Both definitions then go into the `tools` array passed to `client.beta.messages.toolRunner`, where `client` is the SDK client.

With these thin wrappers in place, the agent cites specific building code sections in every finding it writes, and the app can show each flagged item next to the section that was checked.